**Apart from taking the containers down, is there anything on a departing Docker Compose host that I should clean up when stopping its Claude Enterprise MCP tunnel install?**

Yes, two things. Start in the install's deployment directory by stopping the tunnel client and removing the containers:

```bash
docker compose stop tunnel-client && docker compose down
```

Next, take any daily renewal of this install off the host's schedule. Then run `docker compose ls -a`. If it shows other projects from this same directory, repeat the stop command for each one, with `-p <name>` after both uses of `docker compose`:

```bash
docker compose -p <name> stop tunnel-client && docker compose -p <name> down
```

Token revocation, CA revocation where nothing else uses the CA, and credential deletion come after this step.